**Design note: a Console-first workflow for Claude Managed Agents**

**Proposal.** Shape each new agent in the visual agent builder of the Claude Console, and write application code afterward.

**Reasoning.** The builder exists so that an agent can be created, configured and tested interactively, and later run from code using the API. Settings can be revised repeatedly before any code is written. The effort also carries over: as fields are filled in, Console renders the equivalent API request, ready to be copied into our code once the configuration is satisfactory.

**Model choice.** Supported models, from the 5-series releases to earlier ones, are claude-fable-5-2, claude-mythos-5-2, claude-fable-5-1, claude-mythos-5-1, claude-fable-5, claude-mythos-5, claude-mythos-preview, claude-opus-5-6, claude-opus-5-5, claude-opus-5, claude-sonnet-5-6, claude-sonnet-5-5, claude-sonnet-5, claude-haiku-5-5, claude-haiku-4-5-20251001, claude-opus-4-8, claude-opus-4-7, claude-opus-4-6, claude-sonnet-4-6 and claude-opus-4-5-20251101. Picking one model over another does not change the builder's release stage, which is beta for all of them.

**Platform scope.** Managed Agents is offered in beta through the Claude API and Claude Platform on AWS.

**Known limit.** Managed Agents lacks HIPAA eligibility. The exclusion extends to all of its sub-features, so choosing a different part of Managed Agents does not alter it.